Adding a credential, a domain entry, a repository grant, or a plugin for Claude in Slack means editing a bundle, the Claude Tag object that holds those items. On the Enterprise plan, that work doesn't need the Owner role. Creating and editing bundles, and attaching them at the organization, workspace, or channel level, is open to a Claude Tag admin, meaning a member whose custom role has the **Claude Tag Admin** permission.